# Choosing an agent in the employment-legal plugin

Anthropic's Claude for Legal repository includes an `employment-legal` plugin with eight named agents for the situations below. Each result is a draft for attorney review, not a legal conclusion.

- **An offer is about to go out.** Use Hire Reviewer, `/employment-legal:hiring-review`, which examines offer letters and restrictive covenants with a jurisdiction check.
- **A worker's classification is in question.** Worker Classification Screener, `/employment-legal:worker-classification`, tests the proposed engagement against the controlling state test.
- **A termination is proposed.** Termination Reviewer, `/employment-legal:termination-review`, runs it against risk flags specific to the jurisdiction.
- **An internal investigation is needed.** Investigation Lead, `/employment-legal:investigation-open`, opens the matter, tracks it, adds to it and summarizes it.
- **A policy must be written.** Policy Drafter, `/employment-legal:policy-drafting`, drafts employment policies and adds state supplements where the law differs.
- **The company is entering a new country.** International Expansion Planner, `/employment-legal:expansion-kickoff`, starts the planning between an employer of record (EOR) and an entity, along with the briefing for outside counsel.
- **Someone has a quick question.** Wage & Hour Q&A, `/employment-legal:wage-hour-qa`, gives jurisdiction-aware answers for the "quick question" channel.
- **Employees are out on leave.** No command is involved, because Leave Tracker is a scheduled agent. It monitors open leaves with FMLA, CFRA, PFL and ADA deadlines (Family and Medical Leave Act, California Family Rights Act, paid family leave, Americans with Disabilities Act) and raises decision-point alerts.